A user who runs an audit of default-reachable but unused code gets two kinds of output at the end: files on local disk and a report in the conversation. The files are findings/, inventory.md and handoff.md, arranged as SKILL.md prescribes and never written anywhere but locally, while the report arrives as the last message Claude sends. These closing instructions belong to the Default Attack Surface Reduction stage, which is stage 1 of the attack-surface-analysis skill in Anthropic's Claude Security plugin for Claude Code.